**Catching a plugin that claude.ai would refuse**

claude.ai refuses a plugin that contains files in its `bin/` folder. Plugin authors got a way to spot this in Claude Code on December 3, 2026, when version 2.1.336 added a validation warning for it. The command that reports the warning is `claude plugin validate`. An author who wants the check to fail outright on such a plugin adds the `--strict` flag.